**The `source` field of image and document blocks**

`source` tells the Claude API where an image or PDF comes from, and both image blocks and document blocks need it. It has three forms, chosen by the `type` inside it. `"base64"` carries the file itself, written as text in the request. `"url"` points to a public URL. `"file"` gives a file ID that the Files API returned from an earlier upload. These Python values show each form for an image:

```python
{"type": "base64", "media_type": "image/jpeg", "data": image_data}
{"type": "url", "url": "https://platform.claude.com/docs/images/vision-example.jpg"}
{"type": "file", "file_id": uploaded.id}
```